A print shop prototyped its order-proofreading tool in Python on AWS and is now rewriting it in Go, with a small C# service alongside. The prototype passed its AWS-signed token through `identity_token_provider`, and the team needs the matching option in the other languages.

This is Workload Identity Federation (WIF): the workload calls AWS STS `GetWebIdentityToken` with the audience `https://api.anthropic.com`, then passes the result to the Anthropic SDK's federation credentials for Claude API access. The option that receives the token is named differently in each SDK:

- Go: `option.WithFederationTokenProvider()`
- C#: `IdentityTokenProvider`
- TypeScript: `identityTokenProvider`
- Java: `IdentityTokenConfig`
- PHP: `identityProvider`
- Rust: `.identity_token()`

The print shop uses the first two. Refresh behavior carries a condition: where the option takes a token provider, the SDK calls STS again on each refresh.